An event-ticketing site depends on one agent for handling seat-change requests. To keep a cleanup script from removing things, the team denied `aws-external-anthropic:Delete*` on the script's role. The script still archived the agent.

On Claude Platform on AWS, agents cannot be hard-deleted; archiving is the only option. The route is `POST /v1/agents/{id}/archive`, and its IAM action is `ArchiveAgent`. That name does not start with `Delete`, so the `Delete*` denial never applied to it.

Denying `ArchiveAgent` closes this particular gap. If the script should make no changes to agents at all, the policy must deny the action behind each write route under `/v1/agents`:

```text
aws-external-anthropic:CreateAgent
aws-external-anthropic:UpdateAgent
aws-external-anthropic:ArchiveAgent
```

The read actions `GetAgent` and `ListAgents` are unaffected by these three denials.